After a campground network adds a lakeside site as a new child organization, the developer behind its Claude-based reservation helper appends the site to a list and expects the head-office credential to pull its tamper-evident access history like the others.

Being a child of the parent is not sufficient. A parent-organization key reads a child's Access Transparency transparency log only when that child organization is enrolled. This log, in beta and part of Access Transparency for eligible customers, is a signed, append-only record of access events served by the Compliance API. For an enrolled child, the request identifies which log to read by passing `organization_id`.

The developer should confirm enrollment first. A log is also created only when the first Access Transparency event is recorded after enablement, and until then every transparency log endpoint returns `404`. Once readable, the lakeside site gets its own verification and state.